**Forum answer: "Must I create the tunnel in the Console before running the Helm chart?"**

> I have research-preview access to MCP tunnels on Claude Platform and want to deploy with Anthropic's Helm chart. Do I create the tunnel first?

That depends on how the chart authenticates to the Tunnels API.

**With programmatic access (the recommended path), it's optional.** You provide a Workload Identity Federation rule with scope `workspace:manage_tunnels`. The setup component fetches the tunnel token, generates a CA and server certificate, registers the CA with Anthropic and saves it all in a Kubernetes Secret. The `tunnel` block of `values.yaml` decides where the tunnel comes from:

```yaml
tunnel:
  id: ""
  tokenVersion: "1"
```

Leave `id` empty and the setup hook creates a tunnel during install. Enter a `tnl_...` ID and the release attaches to one that you made in the Claude Console. The other key, `tokenVersion`, handles rotation: increment it and the next upgrade rotates the tunnel token.

**Without programmatic access, yes, always.** Manual provisioning begins with a Console-created tunnel, and you need its ID, token and tunnel domain. The credential work is yours as well: get the token from the Console, generate the CA and server certificate, register the CA in the Console and hand the credentials to the cluster as Secrets. This path also uses `openssl`, version 1.1.1 or later.

The tunnel and the authentication method are two of five prerequisites. The remaining three are a Kubernetes cluster that you can deploy to with `helm` and `kubectl`, outbound network connectivity from that cluster, and one or more running MCP servers reachable at the addresses under `gateway.config.routes`.